# Design note: seeing what a Claude agent did and why it cost what it did

**Goal.** Our inventory agent runs on the Claude API through an Anthropic SDK. We want to follow each request and tool call, and we want explanations for unexpected outcomes.

**Tracing.** Claude Platform supports OpenTelemetry, which traces Messages API requests, tool uses and Managed Agents sessions with spans. The spans have two origins. SDK tracing is emitted in our application by the Anthropic SDK, covering each request it sends and each tool its tool runner runs. API tracing is sent by the Claude API to our observability platform, covering each model request and tool use that the API runs. We plan to collect both, since each describes the work of a different side.

**Counting tool calls.** The agent uses programmatic tool calling, in which Claude calls our tools from code in the code execution container instead of making one model round trip per call. Dashboards must not treat the number of tool calls as the number of model round trips.

**Counting declines.** An error-rate alert will not capture classifier refusals. On some Claude models, safety classifiers can decline a request, and the decline is returned as a normal response, not an error. Our response-handling code has to record these separately.

**Explaining cache misses.** The agent relies on prompt caching, which reuses a cached prompt prefix from a recent request. For unexplained misses we use cache diagnostics, which sets a request against our previous one and reports the place where the prompt prefix changed.